Halfway through connecting a veterinary clinic's appointment MCP server to Claude, a developer has run the provisioning container and still needs a hostname and a credential for the remaining steps. Both values are already on disk.

In the Docker Compose install of MCP tunnels on Claude Platform (research preview) with programmatic access, the setup component stores the tunnel domain in `data/tunnel-domain` and the tunnel token in `data/tunnel-token`. The proxy config needs the domain, so load it before writing that file from the `mcp-tunnel/` directory:

```bash
export TUNNEL_DOMAIN=$(sudo cat data/tunnel-domain)
echo "$TUNNEL_DOMAIN"
```

The token comes next, just before the containers start:

```bash
export TUNNEL_TOKEN=$(sudo cat data/tunnel-token)
docker compose up -d
```

The compose file takes `TUNNEL_TOKEN` from the host environment and has no default for it. Each new shell needs the export again, and so does the host after a reboot.